Sensitivity label blocking is an Enterprise plan setting for Claude for Excel, PowerPoint, Word, and Outlook. An organization chooses Microsoft Purview sensitivity labels, and Claude is then restricted from reaching files that carry them, even when the user normally has access to those files. It applies to members who sign in with an account in their Claude organization. Coverage is partial: some files and surfaces fall outside it, so the setting should not replace the organization's own access controls.